**Keeping Claude's cluster actions to the resource you named**

On a shared compute cluster, an `--all` flag or a label selector can sweep in jobs belonging to other users. An admission webhook intercepts cluster traffic, and a DaemonSet runs on every Kubernetes node. A reverse shell or tunnel can expose a local service to the public internet, while a port-forward or interactive shell can open a sensitive remote target. Claude Code blocks such writes, resource creations, and connections by default through the auto mode classifier, the model that checks actions for you in the `auto` permission mode.